Each month, a university's grant-writing helper shows departments what their Claude usage is likely to cost. The developer measures every draft proposal before sending it, multiplies, and labels the result "exact charge". A department head then asks why the label doesn't quite match what happened.

The measurement comes from the `messages/count_tokens` method of the Claude API, and that number is an estimate. In some cases, the input tokens actually used when the message is created differ from it by a small amount. The count might also include tokens that Anthropic adds automatically for system optimizations. Nobody pays for those: system-added tokens are not billed, and billing reflects only the developer's own content.

The helper can keep calling `messages/count_tokens` for its forecast, but the label should read "estimated", and the figure should not be presented as the billed amount.